**Textbook passage: one pause, two ways to continue**

Server tools, such as web search, run inside a sampling loop on the server side of the Claude Messages API. That loop is bounded: by default a single request gets 10 iterations. A response that reaches the bound carries `stop_reason: "pause_turn"`, which means that the turn is unfinished and can be continued. How to continue it depends on whether the request enabled Resumable Messages, a beta feature that lets one turn span several requests.

For an ordinary request, the conversation itself carries the state. The client appends the paused `content`, exactly as received, in an `assistant` message and lets that be the final message. A `server_tool_use` block that has no result yet is part of that content and is kept. The tool list is repeated. With the Anthropic Python SDK, and a web search response that has no container ID to return:

```python
if response.stop_reason == "pause_turn":
    continuation = client.messages.create(
        model="claude-opus-5-6",
        max_tokens=4096,
        messages=[
            {"role": "user", "content": "Search for latest AI news"},
            {"role": "assistant", "content": response.content},
        ],
        tools=[{"type": "web_search_20250305", "name": "web_search"}],
    )
```

Here `response` came from a first call with the same model, tool and user message.

For a request that enabled Resumable Messages, the paused response is continued with its resumption token. The two methods don't mix: a continuation that turns Resumable Messages on but carries no token can be rejected with a 400 error.

*Exercise.* An application uses web search on some requests with Resumable Messages and on others without. State what each continuation must carry. *Answer:* the first kind carries the resumption token. The second carries the earlier messages, the unchanged assistant content with no user message after it, and the same `tools`.